The Owner at a media archive company messages the engineer: the compromised Claude Enterprise MCP tunnel is archived. The stack was installed with Helm under the name `mcp-tunnel`, and the engineer was about to run a lone uninstall.

The compromise response has a four-command sequence, run as soon as the archive is done and never earlier. It cuts open calls.

```bash
kubectl delete deployment,replicaset -n mcp-tunnel -l app.kubernetes.io/instance=mcp-tunnel --cascade=orphan
kubectl delete pod -n mcp-tunnel --grace-period=1 \
  -l app.kubernetes.io/instance=mcp-tunnel,app.kubernetes.io/component=gateway
helm uninstall mcp-tunnel -n mcp-tunnel
kubectl -n mcp-tunnel get pods
```

Other deployment tools need adjustments. An Argo CD install has automated sync turned off before anything else. Argo CD and `kubectl apply` installs both drop the `helm uninstall` line. An install with a different name uses it in place of `mcp-tunnel`. The final command shows whether any tunnel pod is left.